**Everything fires at the top of the hour**

A warehouse system asks the Claude API to write shift handover notes for hundreds of stations, all triggered at 6:00 sharp. Backoff is already in place, yet some notes still end in HTTP 529 (`overloaded_error`), which signals high API demand or service capacity being reached.

Retrying with exponential backoff remains the basic fix, and three further measures can reduce 529s:

- **Use a different model.** Haiku is often less loaded, though that is a tendency and not a guarantee.
- **Spread requests over time.** Staggering stations across the last twenty minutes of a shift removes the burst.
- **Implement request queuing.** Notes wait in a queue, workers drain it at a steady pace, and failed items go back in.

For this system, a queue with staggered start times fits the schedule, with Haiku as a fallback for notes that are still failing.